Tom coaches a youth soccer team and watches its small budget closely. He likes the idea of having an assistant order a set of practice cones, but he has one question: after he says yes to a price, what stops the charge from being larger, or the card from being used again?

When Claude Duet pays with Link, Stripe's digital wallet, it uses a one-time card limited to the amount the user approved. Tom approves the amount in the Link mobile app or at app.link.com, and Claude Duet then pays with that card. The limit matches the figure he approved, and the card is for one-time use.

This is how the Claude changelog described the beta feature on October 21, 2026. It is available on Pro, Max, and Ultra plans in the US, with a US payment method.